In aerospace, medical and defense manufacturing, adding a vendor to the data path raises a security and data-processing question that needs sign-off from the customer's IT. That is one of four caveats to raise before a bridge is built. The others are latency of minutes caused by polling, a mandatory paid plan priced per task so that cost grows with volume, and access to only the connector's exposed triggers and actions, typically a fraction of the API. Claude for Manufacturing's custom-connector skill attaches these caveats to Tier 5 of its access ladder, the Zapier or iPaaS bridge.